The text editor tool lets Claude work directly with a code base by viewing and modifying its text files through the Messages API. Developers can build it into their development tools or an IDE. It can also underpin a code review system in which Claude reviews code and makes improvements, a debugging assistant that helps diagnose and fix issues, a converter that moves files from one format to another, or a workflow that documents code automatically.